A firewall administrator may be asked to allow these outbound paths:

- 443 TCP to `api.anthropic.com`, used by the setup component when provisioning and when rotating tokens.
- 7844 TCP and 7844 UDP to `2606:4700:a0::/44` and `198.41.192.0/19`, the tunnel edge ranges that cloudflared uses at runtime.
- The configured ports of the internal Model Context Protocol (MCP) servers, which the proxy calls at runtime.

That set is the outbound connectivity an MCP tunnel on Claude Platform needs during its research preview.